Two values come back when Go code creates a Claude Managed Agents environment: the environment itself and an error. The call, `client.Beta.Environments.New` in the Anthropic Go SDK, expects a context such as `context.Background()` ahead of its parameters. Once the error has been checked, the new environment's identifier, recognizable by its `env_` prefix, is available as `environment.ID`.

```go
// params is of type anthropic.BetaEnvironmentNewParams
environment, err := client.Beta.Environments.New(context.Background(), params)
if err != nil {
    panic(err)
}
envID := environment.ID // starts with env_
```